**Collecting Anthropic C# SDK spans**

To get the Anthropic C# SDK's spans in an OpenTelemetry setup, register this source with your tracer provider:

```
com.anthropic.sdk.csharp*
```

The spans come from tracing that is built natively into the SDK client. For applications calling Claude through Amazon Bedrock, that native OpenTelemetry support arrived on 2026-10-14 in version 0.14.0 of the Anthropic.Bedrock package.